**`max_retries=100` and `time.sleep(1)`: two separate retry paths**

`max_retries=100` governs outgoing answers in the Python reference client for Claude Managed Agents with async tools. Confirmations and custom tool results use it because an open call waits until it is answered.

```python
client.with_options(max_retries=100).beta.sessions.events.send(session.id, events=[reply])
```

Reading has its own mechanism, placed at the end of the `while True` stream loop:

```python
except anthropic.APIError as error:
    if getattr(error, "status_code", None) in (400, 401, 403, 404):
        raise
time.sleep(1)
```

A failed or prematurely ended stream leads to a 1-second pause and a new connection. Only those four status codes propagate to the caller.